**Q: Testing showed that Claude drops details from our lookup tool once clearing runs, even with memory enabled. We have Java and C# clients. What's the fix, and what's the catch?**

Name that tool in the `exclude_tools` option of tool result clearing, the `clear_tool_uses_20250919` strategy of context editing (beta header `context-management-2025-06-27`). The option is a list of tool names whose uses and results are never cleared.

The spelling varies by Anthropic SDK. Your Java client uses `excludeTools`, as PHP does. Your C# client uses `ExcludeTools`, as Go does.

The catch is space: results that are never cleared go on occupying context. The option matters particularly on Claude Opus 5.6 and Claude Sonnet 5.6, where the API sends no warning to save information before clearing.